# How to Diagnose a Missing Message Loop in a Zoom Windows SDK App

These steps follow the Windows message loop guide in the Zoom plugin for Claude, a partner-built plugin in Anthropic's knowledge-work-plugins repository. A message loop is the code that retrieves and dispatches Windows messages, and the Zoom Windows SDK depends on it to deliver callbacks.

**1. Compare the symptoms.** The guide lists four signs: callbacks never fire, timeouts occur after 10 to 30 seconds, the SDK produces no error messages, and debug output shows "waiting..." while nothing happens. A typical case is an authentication timeout after `SDKAuth`, for example after 30 seconds, because queued messages were never dispatched.

**2. Log from inside the callback.**

```cpp
void onAuthenticationReturn(AuthResult ret) {
    std::cout << "CALLBACK FIRED!" << std::endl;  // Does this ever print?
}
```

If "CALLBACK FIRED!" never appears, the application is not processing messages.

**3. Inspect the waiting code.** The guide marks two forms as wrong. One only sleeps:

```cpp
while (!g_authenticated) {
    std::this_thread::sleep_for(std::chrono::seconds(1));
}
```

The other waits on a `std::condition_variable`:

```cpp
std::unique_lock<std::mutex> lock(mutex);
cv.wait(lock, []{ return g_authenticated; });
```

Neither handles Windows messages, so the callback cannot fire.

**4. Replace the wait with a message loop that keeps the condition check.**

```cpp
while (!g_authenticated) {
    MSG msg;
    while (PeekMessage(&msg, NULL, 0, 0, PM_REMOVE)) {
        TranslateMessage(&msg);
        DispatchMessage(&msg);
    }
    std::this_thread::sleep_for(std::chrono::milliseconds(100));
}
```